**One request for a bucket that a workspace names twice**

Suppose a workspace on Enterprise Frontier Safeguards (EFS, in beta) points at the same customer-owned Amazon S3 bucket from both of its storage settings. Changing only one of them leaves the bucket attached, because every field that names the bucket has to change. You don't need two Admin API calls, though. A single request can switch `inference_data_privacy.safeguards_storage` and `inference_data_privacy.transcripts_storage` together, and the value that each one takes is `{"type": "internal"}`.